**What is tl;dv, and what is its connection to Claude?**

tl;dv is a small software company based in Europe, and its platform specializes in meeting intelligence, which means turning what is said in meetings into summaries and insights. It is a customer of the Claude Platform and the subject of one of Anthropic's Claude customer case studies. That case study lists tl;dv's industry as Software, its company size as Small and its location as Europe. It describes the Claude integration as changing tl;dv from a meeting recap tool into an AI-powered analytics engine.